Half of Mateo's codebase for a release-notes generator has turned into plumbing: formatting requests, parsing replies and tracking what to send next to an outside tool provider. The part he cares about, turning repository data into readable notes, gets the least attention. An MCP (Model Context Protocol) client removes that burden when the provider is an MCP server, a program that offers tools. The client takes care of the message exchange and the protocol details with MCP servers, so the application does not have to. Mateo's code makes simple requests of the client, such as asking which tools are available or asking it to run one, and the client sends the matching protocol messages. He keeps access to external tools and data sources while his own work stays on the application logic.